Twenty-nine days after creation is the window for collecting output from an asynchronous Claude batch. A batch created on March 1, for instance, has results available until March 30, whether processing took one hour or most of a day, because the clock starts when the batch is created. This availability period applies to the Message Batches API (`POST /v1/messages/batches`), which processes Messages API requests asynchronously on Claude Platform.